An overzealous cleanup deleted one small settings file from a plant nursery's local test folder, and the developer remembers only that it mentioned a port and some certificate paths.

The file is `config/mcp-proxy.yaml` from the MCP tunnels quickstart for Claude Platform (research preview). It configures the proxy that sits between Claude's tunnel and the private MCP server. It has four top-level keys: `listen_addr`, `tunnel_domain`, `tls` and `routes`. On macOS or Linux, with `TUNNEL_DOMAIN` exported to the **Domain** shown in the Claude Console, this recreates it:

```bash
cat > config/mcp-proxy.yaml <<EOF
listen_addr: ":8080"
tunnel_domain: ${TUNNEL_DOMAIN}
tls:
  cert_file: /data/tls.crt
  key_file: /data/tls.key
routes:
  echo: http://hello-mcp:9000
EOF
```

The `tls` paths name the server certificate and key, and `routes` maps the `echo` subdomain to the sample server.